**Our team handles approvals as well as contracts. Am I right that the SignNow plugin for Claude is pitched at more than just contracts?**

Yes. The SignNow listing on the Claude marketplace names three kinds of work: contracts, agreements and approvals. For any of them, the listing says, Claude handles the SignNow actions, so that you can focus on your work and not on chasing signatures. The listing also makes a claim about speed, in these words: "Get documents signed faster without switching between tools." That is the listing's own claim, and it rests on the plugin's MCP server connecting Claude directly to your SignNow account, so the signing workflow is managed in conversation.